In `claude-md-or-agents-md`, the default mode of Claude Code's agents-md mod, the `prompt.context` hook adds nothing when the project has a `CLAUDE.md` of its own. It checks the handed files first, then walks `$.fs.ancestors`, so a `CLAUDE.md` the engine loaded and then withheld still counts. When it loads `AGENTS.md` files, it names them in the debug log through `$.ui.log` with `to: "debug"`, and nothing appears in the transcript:

```
no CLAUDE.md found; AGENTS.md loaded: <paths>
```

The line is written once, and again after a move to another project root.